What did $378 USD per run buy in a search for planted defects across about 22 million tokens of Python code? It bought 5.0 more points of mean F1 than the $200 USD run of Claude Opus 5.5 alone at `medium` effort, and 2.7 more than the $236 USD run of that model at `high`. Those prices work out to 1.9 and 1.6 times the cost. The configuration was Claude Fable 5.2 alone at `medium` effort, scoring 0.877 in pre-release runs of Anthropic's internal defect-search benchmark on Claude Managed Agents.